A hotel group's guest-messaging team gets an overnight alert that one manager edited twelve security sign-offs within an hour. The manager remembers six. It turns out that the team's import job crashed, restarted, and saved the same batch twice.

Those records are Security posture activities from the Compliance API Activity Feed, stored in the team's security information and event management (SIEM) system. Any detection rule that counts them should first deduplicate them by `id`, so that a second copy of an activity adds nothing to the total.

Anthropic's sample rule for many attestation (sign-off) changes by one person counts distinct `id` values:

```sql
type == "org_security_control_attestation_updated"
AND actor.type == "user_actor"
| group by organization_uuid, actor.user_id over a sliding 1 hour of created_at
| where count(distinct id) >= 10
```

With that count, the manager's total is six. The 10 and the 1 hour are example values.